To run a TypeScript Agent SDK query without the user, project or local settings files on disk, leaving options blank will not work, because the default loads all three. You have to name no sources explicitly, by passing an empty array to the `settingSources` option of `query()`. Be aware that some inputs lie outside this option's reach and continue to be read.

```typescript
import { query } from "@anthropic-ai/claude-agent-sdk";

// Skip user, project and local settings
const result = query({ prompt: "Analyze this code", options: { settingSources: [] } });
```